**Letting users refine the plan after it is delivered**

After seeing a finished branding plan, a user may want to say "show me that with a serif instead" or ask for a darker purple. As shipped, the AskUserQuestion HTML previews demo cannot take such messages, since it is one-shot and stops at the plan. Extending it requires no edits to the `canUseTool` callback that relays `AskUserQuestion` questions and answers; the work is confined to how prompts are supplied to the agent. The feature of the Claude Agent SDK (used here from TypeScript) that enables this follow-up chat is streaming input.